**How skill version requests show up in the Compliance API**

Creating or deleting a skill version is logged in the Claude Compliance API with the `skill_id` and the `version` number of the affected version. The requests that cause these records are:

```
POST /v1/skills/{skill_id}/versions
DELETE /v1/skills/{skill_id}/versions/{version}
```

A version created with the `POST` request appears in `GET /v1/compliance/activities` as `platform_skill_version_created`. One removed with the `DELETE` request appears as `platform_skill_version_deleted`.